Automatic caching, a single top-level `cache_control` field in a Claude Messages API request, manages breakpoints for you and is the recommended start for multi-turn conversations. Explicit block-level breakpoints suit prompts whose sections change at different frequencies. With either method, put stable material such as system instructions, background information, large contexts and frequent tool definitions at the beginning, and analyze cache hit rates regularly. In the Python SDK:

```python
client = anthropic.Anthropic()

response = client.messages.create(
    model="claude-opus-5-6",
    max_tokens=1024,
    cache_control={"type": "ephemeral"},
    system="You are a tutor who explains literary works.",
    messages=[{"role": "user", "content": "Summarize 'Pride and Prejudice'."}],
)
```